**Q: After interrupting my Claude Managed Agents session, are the workflow runs frozen until I come back? I'd like to pick it up later.**

Don't count on it. Following a `user.interrupt` in Claude Managed Agents (beta), the session's dynamic workflow runs might pause or might keep running, and their events might not show which of the two happened. Even a paused run isn't safely parked: its lifetime might keep passing, so it can end with `timeout_error` while you are away. If you still want the work, send a `user.message` asking the agent to continue its runs; if you don't, ask the agent to stop them.